**I'm wrapping Jira in a TypeScript MCP server and was planning to call it `jira-mcp-server`. Does that fit Anthropic's convention?**

It does, and `jira-mcp-server` is one of the two examples given in the SDK v2 guide of the mcp-builder skill in Anthropic's anthropics/skills repository. The other is `github-mcp-server`. The pattern is `{service}-mcp-server`, written in lowercase with hyphens and with no version numbers. The guide applies it to both the package and the server, so the `name` in package.json matches the name passed to the `McpServer` constructor:

```typescript
const server = new McpServer({ name: "jira-mcp-server", version: "1.0.0" });
```

The version goes in its own `version` field rather than in the name.